**Questions and answers on "The Enterprise AI Transformation Guide for Life Sciences"**

**Whose approach does the guide present?**
The approach is Anthropic's. In the guide's introduction, Anthropic states that it has developed "a proven approach to bringing AI to life sciences organizations."

**Did Anthropic develop that approach alone?**
By its own account, it did not. The sentence that introduces the approach begins "Working alongside our customers," so Anthropic presents it as something developed with the organizations that it serves.

**What setting is the approach meant for?**
It is meant for regulated science. Anthropic says that the approach is built for the realities of that kind of work.

**Which people inside a life sciences organization are receiving frontier AI, according to the guide?**
The guide names scientists and regulatory teams. Its first sentence says that life sciences organizations "are putting frontier AI into the hands of their scientists and regulatory teams."

**What benefit does the guide report, and for whom?**
The reported benefit is pace of work. Anthropic writes that "the early movers are seeing real gains in how quickly they can work." The statement is attached to early movers specifically, that is, the life sciences organizations that have been first to adopt.

**How long is the guide, and where is it published?**
It is marked as a 35-minute read and appears among the resource guides on claude.com.